Prompt caching that already appears in Claude API code is not proof that the application is benefiting from it. The code or logs should confirm that it works, and the sign to look for is cache reads above zero. The same holds for any latency optimization a project says it already uses: verify first, then search elsewhere for gains. `/claude-api latency-optimize` makes this check when asked "we already stream and cache, what's left?", without re-teaching what the team already does.